The "Fast Decision Tree" in the Zoom plugin's Meeting SDK Web Client View runbook maps symptoms to likely causes, and its first entry covers 401 or signature errors. For these it points to the backend signature claims, to time skew, or to a mismatch in app credentials. The signature in question is the Meeting SDK signature/JWT that the backend generates. The plugin belongs to Anthropic's knowledge-work-plugins repository.